Whether a streamed Claude API response gets assembled into a complete message depends on which Python SDK call started it. If the code needs that assembled message, the `messages.stream()` helper supplies it through `get_final_message()`:

```python
with client.messages.stream(
    model="claude-opus-5-6",
    max_tokens=64000,
    messages=[{"role": "user", "content": "Write a story"}]
) as stream:
    message = stream.get_final_message()
```

The form that hands over events one at a time without accumulating a final message is the low-level call, `client.messages.create()` with `stream=True`.